"Make something for the open house," the principal said, and left. Hana, the school's office manager, now has Canva open and no idea whether the piece is for current parents or new families, what it should get them to do, or whether she owes a poster, a handout or both.

Those gaps are what canva-design-brief addresses. It is a skill in Canva Design Skills - Automations.app, a plugin in the Claude marketplace made by Automations.app. The skill clarifies three things: the audience, the objective and the deliverables. For Hana these are who the piece is for, what it should accomplish, and which items must be produced. The listing places this step before building a Canva design, so it belongs at the stage she is in now. The Add to Claude link on the plugin's page installs it.